How many Claude API calls does it take to check a list of user comments against a set of unsafe content categories? In Anthropic's Python example, just one. The comments and the categories are written together into a single user prompt, that prompt is sent through one `client.messages.create` request, and the parsed assessment is returned to the caller. All of this happens inside a function that is invoked once for the entire list:

```python
response_obj = batch_moderate_messages(user_comments, unsafe_categories)
```

Its signature is `batch_moderate_messages(messages, unsafe_categories)`.